T-Mix, T-Mobile's offering for personalizing wireless plans and benefits, required more than changing what a plan includes. T-Mobile's teams had to rethink how plans and benefits are configured, how orders are processed, and how different systems work together across digital channels and stores. As Anthropic's December 17, 2026 article explained, thousands of interconnected systems sit behind every T-Mobile customer interaction, from commerce and orders to partner integrations and provisioning.